**Q: Sonnet vs. Opus: what do I tell staff in two sentences?**

For Claude Enterprise users, Anthropic suggests roughly this: "Use Claude Sonnet for everyday, well-scoped tasks such as writing, analysis and Q&A, where its speed helps. Use Claude Opus for harder, multi-step work, including coding and agentic tasks, or whenever quality counts for more than speed."

In practice, a marketer tightening a paragraph or asking a quick question belongs on Sonnet, which is fast and still highly capable. An engineer working through a truly complex problem with many steps belongs on Opus. The split matters for spend too, because Sonnet has moderate token intensity and Opus has high.